**Allowing a site while excluding one of its subdomains**

A job listings aggregator should read `example.com` but skip `ads.example.com`. Its author put the first host in an allow list and the second in a block list on the same tool. The API answered with a 400 `invalid_request_error` whose message included `Only one of allowed_domains or blocked_domains may be set.`

In Claude Managed Agents (beta header `managed-agents-2026-04-01`), one `web_search` or `web_fetch` config entry holds at most one of the two lists. The author has to pick. Blocking `ads.example.com` leaves other sites unrestricted by that entry. Allowing only the wanted subdomains keeps the tool narrow, because a listed subdomain does not cover its siblings or its parent:

```python
{
    "name": "web_fetch",
    "allowed_domains": ["jobs.example.com", "careers.example.com"],
}
```

That Python SDK entry goes in the `configs` of `agent_toolset_20260401`. The rule is per entry, so `web_search` may use the other kind of list.